**Q: What's UST's Claude product for banks, and which tasks does it cover?**

It is called UST FinX. FinX embeds Claude-powered agents directly into bank operations, and the UST case study on claude.com names three tasks they handle: intelligent case handling, servicing automation, and decision support. Banks are among the clients for which UST, a global digital transformation company, builds and runs technology. FinX sits alongside UST CarePath for healthcare and UST IntelliOps for telecom as a system with Claude embedded, and in banking UST pairs Claude with human approval steps and audit controls, the same arrangement it uses in the other two industries.